Because a Model Context Protocol (MCP) tool, a server-provided function that the AI model executes, amounts to arbitrary code execution, it calls for appropriate caution. No tool may be invoked by the host LLM application until the user has given explicit consent, and the user should know what the tool does prior to authorizing it. MCP names this security principle Tool Safety.